# The Layout and Command Line of Anthropic's Sandbox Runtime

Anthropic's Sandbox Runtime (`srt`) is a beta research preview that enforces filesystem and network restrictions on processes at the OS level, without a container. It works as both a CLI tool and a library, and each has its own file: `src/cli.ts` is the entrypoint of the `srt` command, and `src/index.ts` holds the library exports.

Shared utilities sit in `src/utils/`: `debug.ts` for debug logging, `settings.ts` for reading settings, `platform.ts` for platform detection and `exec.ts` for command execution. The implementation is in `src/sandbox/`. It includes `sandbox-manager.ts`, the Zod validation schemas in `sandbox-schemas.ts`, violation tracking in `sandbox-violation-store.ts`, and two network-filtering proxies, `http-proxy.ts` and the SOCKS5 `socks-proxy.ts`. Three further files cover Linux bubblewrap, macOS sandbox-exec and Windows srt-win sandboxing.

The command wraps any other command with security boundaries:

```bash
srt echo "hello world"
srt --debug curl https://example.com
srt --settings /path/to/srt-settings.json npm install
```

The second form adds debug logging, and the third names a custom settings file.

A settings file is optional. When nothing exists at `~/.srt-settings.json`, built-in defaults apply: no network access, no writes outside the default write paths, and unrestricted reads.

A file that is present but empty, unreadable or invalid is handled differently. `srt` reports an error and exits without falling back to the defaults, which are a different config rather than a weaker one. A fallback would drop the file's `denyRead`, `allowRead` and credential rules along with everything else it said. A file named with `--settings` follows the same rule and must also exist.